Changing the server setting first would block new sessions for any agent that still has workflows, because self-hosted Claude Managed Agents doesn't start such sessions while dynamic workflows (beta) are off. Prepare the agents beforehand. Those affected have the multiagent type `multiagent_20261001`, and their owners disable workflows in each agent's workflow settings. Any client or scheduled deployment still on an earlier version then moves to the new one. Only after that do you set `enabled: false` under `workflows:` in the settings file.